**Mapping Chromium versions to a Samsung browser release**

Chromium 106, 111 and 118 are the bases for three consecutive releases numbered 20.0, 21.0 and 22.0 respectively. A lookup like this is needed because the browser in question numbers its releases by its own scheme even though it is built on Chromium. That browser is Samsung Internet, and the mapping is reported in the Zoom plugin's browser support reference for the Zoom Meeting SDK for Web. The Zoom plugin is a partner-built Claude plugin for Zoom integrations.